The Agent SDK was a subject of Jared Sires's experiments when Anthropic profiled him on June 5, 2026. Sires, product manager of Anthropic's go-to-market team, was also chaining workflows, meaning that the output of one Claude run feeds the input of the next. The article, "How one Anthropic seller rebuilt his team's workflows with Claude Code," described this work as pushing further into agent territory.